**What is the Kajabi connector for Claude, in a sentence or two?**

The Kajabi connector is an integration listed in the Claude marketplace that lets Claude manage a creator business directly inside Kajabi. Its listing carries the tagline "Build and grow your Kajabi business with Claude." In practice, the connector gives Claude a set of tools, meaning named actions it can call, such as `create_course` and `create_broadcast`, along with read tools such as `list_orders` for looking at existing data. The marketplace page offers an "Add to Claude" link for adding it.